**`anthropic-version` and `anthropic-workspace-id` on Get File Metadata**

`anthropic-version` and `anthropic-workspace-id` are the two headers listed for the Claude API's Get File Metadata endpoint, `GET /v1/files/{file_id}`. Both take string values, and both are marked optional. The example requests set the first as `anthropic-version: 2026-10-21`, and the Claude Platform on AWS example also sends `anthropic-workspace-id`, filled from the variable `$ANTHROPIC_AWS_WORKSPACE_ID`.